**Tool Reference: Find Your Great Connector for Claude**

The Find Your Great connector exposes tools through which Claude reads a user's Find Your Great work record. Access is read-only, and its purpose is to let users ask about their own work in plain language rather than piece it together from memory.

The connector's listing on the Claude marketplace puts the total at 44 tools. It says that all of them are read-only and that the connector never writes to the user's account on behalf of an AI client. The tools below are among them.

Names that refer to work activity:

```
list_activities
get_activity_detail
get_project_detail
get_decision_detail
get_meeting_detail
get_meeting_feedback
get_episode_detail
get_feature_detail
```

Names that refer to impact or to a summary of the user's work:

```
get_impact_summary
get_impact_stats
get_impact_model
get_impact_feed_detail
get_what_you_do_summary
```

Names that refer to evaluations, scores and members:

```
get_evaluation_detail
get_score_history
get_member_scores
get_member_detail
get_member_impact_chain
```

Names that refer to teams and plans, followed by three others:

```
get_team_detail
get_team_goal_detail
get_plan_detail
get_great_detail
get_value_barrier_detail
get_company_research
```

These four groups contain 24 names, so they cover part of the 44-tool set. Of the 24, `list_activities` is the only one that begins with `list_`, and the other 23 begin with `get_`.